**Where to look for running calls before starting the next thread**

Q: My message thread uses async tools and just compacted with a good summary. Is scanning that last response enough before I create the new thread?

A: Scan your own copy of every message you sent on the thread, including the request that hit the trigger. You're looking for a call whose latest `tool_result` has `status: "running"`, and you repeat this whenever a response has a `compaction` block.

If one turns up, hold off on the new thread. Send the full conversation to the Claude API without `thread`, still including the beta `compact_20260112` edit, with the earlier messages first and the block passed back after them. Stay off threads until a later `compaction` block has a summary and no call running at it, then create the thread from that block.